**Q: How does the oncall-kit webshop policy know a deploy is in progress? What if the bot never says it finished?**

It relies on the release bot, which posts a start and a finish for each service in #releases; this is the `deploys` binding. In the fictional policy at examples/run1-webshop/ONCALL.md in anthropics/oncall-kit, a deploy window is open from a start post until its matching finish post. When a start has no finish, the window stays open for 30 minutes after the start. The deploy is then assumed to be stuck, and the policy treats a stuck deploy as its own incident. The 30-minute figure is the made-up shop's setting.